**GitHub calls authenticate fine through our egress gateway, but a second service that reads `X-Service-Token` doesn't get the real secret. What am I missing? (Self-hosted Claude Managed Agents, Docker Compose.)**

That header isn't on the gateway's swap list yet. The egress gateway replaces an environment variable credential's placeholder with the real value, and by default it does so in just one header, `Authorization`. Your GitHub calls use that header, while the second service uses another.

For the Compose stack, list the additional header in `CMA_EGRESS__SWAP_HEADER_NAMES` in `.env`. The corresponding server setting is `egress.swap_header_names`. In either place, list `X-Service-Token` together with `Authorization`. Headers are the only option here, because the gateway never puts a value into a URL or a request body.